The testing rules in the anthropic-sdk-rust `CLAUDE.md` require a behavior change to come with a test that fails before it and passes after. Both sides of a guard are tested. Behavior is tested through the public API with HTTP mocked, and for code that shapes a request, the test asserts on the wire request: method, path, headers and body. The generated tests for API methods only check shapes against the mock server, so a behavior test for hand-written code goes in a hand-written file.